**SharedArrayBuffer and video features in the Zoom Meeting SDK for Web**

Two video complaints in the Zoom Meeting SDK for Web can share one root: the browser's `SharedArrayBuffer` is not available to the page. The troubleshooting guide of the Zoom plugin, kept under partner-built/zoom-plugin in Anthropic's knowledge-work-plugins repository, describes both.

The first complaint is video that stays at low resolution. Two console lines reveal whether this is the cause:

```javascript
console.log('Cross-origin isolated:', window.crossOriginIsolated);
console.log('SharedArrayBuffer:', typeof SharedArrayBuffer === 'function');
```

The remedy is a pair of headers, abbreviated COOP and COEP:

```
Cross-Origin-Opener-Policy: same-origin
Cross-Origin-Embedder-Policy: require-corp
```

The second complaint is a virtual background option that is missing or grayed out. Here `SharedArrayBuffer` is only one of three possible causes. The others are an unsupported browser (Safari, iOS or Android) and hardware limitations. The SDK can report support directly, along with a reason when the answer is no:

```javascript
ZoomMtg.isSupportVirtualBackground({
  success: (data) => {
    if (data.result.isSupport) {
      // VB supported
    } else {
      console.log('VB not supported:', data.result.reason);
    }
  }
});
```

The header check has a fixed place in the guide's five-step quick diagnostic workflow. A developer reads the browser console for errors first, then confirms that the signature is valid and unexpired. Checking COOP/COEP headers for HD features is step three. Step four verifies that the SDK version is supported, and step five is to test in Chrome or Edge first, as they are the most compatible browsers.